During a morning outage of the internal web server that hosts the proxy rules file, a network operator at a publisher saw Macs running Claude's desktop app reach the internet without the proxy. Some of that traffic continued after the server came back.

Both observations match how Claude Desktop on 3P, the third-party deployment, handles `egressProxyPacUrl`, the key that points to a proxy auto-config (PAC) file. If the PAC file can't be fetched, the app goes direct. On macOS and Windows, Claude's VM gets a copy of the file at each start. When that step fails, the VM goes direct until its next start, which accounts for the traffic that outlasted the outage.

An organization that cannot accept this fallback should block direct connections, since the key alone does not stop them.